Microsoft Foundry (hosted on Azure) offers turning off thinking, which has Claude respond with no reasoning first, on six models through the Messages API. The supported models are Claude Opus 5, Opus 4.8, Sonnet 5.5, Sonnet 5, Haiku 5.5 and Haiku 4.5. For Claude Opus 5 and Claude Haiku 5.5 the `thinking.type` value is `disabled`, and for Claude Sonnet 5.5 it is `between_tools`. Those three models allow it at `high` effort or lower.